When Claude Haiku 5.5 begins a response directly with a tool call and no thinking, a forced tool call may be the reason. Forcing happens when a Messages API request sets `tool_choice` to `any` or names a specific tool, and Claude Haiku 5.5 skips thinking in both cases. A developer who wants reasoning ahead of the call describes in the prompt when the tool applies and sends `tool_choice: {"type": "auto"}`.